**From the mistake to the value that reports it**

Placing a fifth prompt caching breakpoint in a request on a Claude message thread (beta) exceeds the limit of 4 and is reported as `cache_control`. An unsupported context edit or compaction form is reported as `context_management`. Setting `fallbacks` in an organization that can't pair it with threads is reported as `fallbacks`. These strings appear in `error.details.unsupported`, a list that the API may extend, so a client facing an unknown string should drop `thread` and send the complete conversation.